Because the SDK Secret must never appear in client code, a production web app using the Zoom Meeting SDK needs a server that creates signatures. One shape for it is a Node.js route that accepts `meetingNumber` and `role` in the request body and returns JSON holding `signature` and `sdkKey`. The route is declared with this opening line:

```javascript
app.post('/api/signature', (req, res) => {
```

The requirement and this example both come from `build-zoom-meeting-sdk-app`, the Meeting SDK skill in the Zoom plugin of Anthropic's knowledge-work-plugins repository.